Where should the running time go in a request? A developer of a garden-design agent on the Claude API faces that choice while a customer waits for a planting plan. The preferred form for an elapsed-time clock is a new message, specifically a mid-conversation system message, on models that accept one. For a model that doesn't, the in-message form applies: the clock goes at the end of the newest user message. In that form, old readings pile up in the history, and tidying them away is a mistake. Each earlier clock stays exactly as it was sent, so the cached prefix still matches. One check comes first: some models read harness text inside or straight after a tool result as a possible prompt injection.